# Questions and answers: when a turn-scoped reminder clears in a Claude agent loop

A turn-scoped system message in the Claude Messages API has `role: "system"` and `clear_at: "next_user_message"`. It is a beta feature, enabled with the `mid-conversation-system-clear-at-2026-08-21` header, on models that support mid-conversation system messages, including Claude Opus 5.6. The model receives its text until a later `user` message exists, after which it is *cleared*.

**Does Claude's reply clear the message?**
No. Assistant turns have no clearing effect; only a user message does, and one that holds nothing but `tool_result` blocks counts.

**What happens when a turn pauses or server tools run?**
Neither an assistant turn paused with `pause_turn` nor a server-side tool loop introduces a user message. The reminder is still visible to the model on that continuation.

**Why did my reminder vanish in a client-side tool loop?**
Your application returns results in a user message, and that clears the reminder. Append another copy after each `tool_result` message and leave earlier copies in place. Claude Sonnet 5.5 might ignore a reminder that follows every tool result, so send them less often on that model.

**Do the old copies increase my input tokens?**
They do not. Cleared copies are absent from both the response's usage figures and token counts.

**Can a user message come right after the reminder?**
That order returns a 400 error. An `assistant` turn has to sit between the two. The placement rules for system messages that carry content keep applying even after the message has been cleared.

**How should parallel tool results be arranged?**
Collect all results from the round into a single user message and put the reminders after it. Inserting a reminder between two user messages of results breaks the placement rule.